**`Authentication failed`: an opaque message by itself**

`Authentication failed` is the message in the HTTP `401` response, with error type `authentication_error`, that a failed Workload Identity Federation (WIF) token exchange can return when a Kubernetes pod tries to obtain Claude API access. The response is opaque: it reports the failure without the cause. The deny reason is recorded in the Claude Console, on the authentication history page at `https://platform.claude.com/keys/workload-identity?tab=history`, which is the place to check first.